**Q: My Managed Agents session on Amazon Bedrock mounted an empty S3 output folder without trouble. Now there's one file in it and every start fails with `s3_access_denied_error`. What changed?**

The likely cause is a role that can write to the folder but not read it. Such a folder can mount while it is empty, then fail at every start with `s3_access_denied_error` once it holds a file.

In Claude Managed Agents on Amazon Bedrock (beta), the sandbox's execution role must be able to list and read an `s3_mount` folder in either mode, `read_write` or `read_only`. That same role must be able to read any file you attach as an `s3_object`. Grant these permissions to the execution role of the sandbox named by `environment_id`, not to the role in `execution_identity`.